# Worked Example: An Aggressive Letter to a Larger Company

This hypothetical follows the `cease-desist` skill of the `ip-legal` plugin, from Anthropic's `claude-for-legal` repository, through one trademark matter. An attorney starts send mode to prepare a cease-and-desist (C&D) letter:

```
/ip-legal:cease-desist --send
```

**Posture.** The team's practice profile sets a measured default. Left alone, that would call for a firm but professional letter, a standard deadline of 14–30 days, consequences mentioned without theatrics and openness to discussion if the recipient responds. This matter's `matter.md`, however, overrides the posture to aggressive. The skill therefore aims for a firm letter with a short deadline, often 7–14 days, which spells out litigation, statutory damages, fees and injunctive relief and includes no settlement softening.

**Risk ratings.** Counterparty diligence must come before the draft. Suppose it shows that the accused company is bigger than the client, owns marks in adjacent classes and has been a plaintiff in earlier IP suits. The skill has Claude weigh size, IP portfolio, litigation history, counsel and forum, then ask whether this company would welcome the letter as an invitation to file a declaratory-judgment (DJ) action in a forum it chooses. The answer is recorded as high, medium or low with a one-sentence reason, and these facts point toward high. Relationship risk is checked as well: whether the client is the company's customer, has investors in common with it, or sees it as a potential acquirer or partner. None is identified here.

**Escalation.** Suppose the profile's automatic-escalation list includes a bigger counterparty, one of the skill's examples alongside a customer, a patent matter and a press-attracting matter. The matter goes to the approver named in the profile. That person signs off before drafting rather than after, so no letter is written until approval arrives.